Marta runs an internal build server that listens for HTTPS on port 8443. Her team's Claude Code sessions call it, and she assumes that an encrypted request on an unusual port slips through the company's outbound gateway unexamined.

The gateway is the self-hosted Agent Proxy, which runs in the team's own network, and the port makes no difference to it. The proxy decrypts HTTPS connections on any port. When a session sends a request over HTTP or HTTPS, the proxy first sends Anthropic a check, which is a description of the request, and it does so before it forwards anything. Marta's build server therefore receives the request only after the check has gone out. Connections to the Anthropic API are the exception that can work differently: there the proxy can forward requests without a separate check.